**Q: A colleague at another company sent me a saved Claude Haiku 5.5 transcript, thinking blocks included. If I replay it from our account, how will those blocks be reported?**

Expect the reason `organization_binding_mismatch`. The Messages API reports it in `input_transformations`, the top-level response array that requires the beta header `thinking-binding-controls-2026-08-01`, when a thinking block is sent by another account. It applies to blocks from Claude Fable 5.2, Claude Mythos 5.2, Opus 5.6, Sonnet 5.5+ or Claude Haiku 5.5.

```json
{"type": "thinking_dropped", "path": "messages.7.content.0", "reason": "organization_binding_mismatch"}
```

A dropped block is removed and not billed. This reason concerns the account, unlike `prefix_binding_mismatch`, which means the conversation history was edited, and `model_binding_mismatch`, which follows a switch to a model that cannot read the block.